To give readers enough detail to assess a leadership group's track record, a company research report can profile its top people individually. Three or four key executives are each introduced by name and title and then given a bio running 300-400 words, and once the profiles are complete a governance section follows. That layout is the Management Team part of the Task 1 Company Research output template in the initiating-coverage skill, published by Anthropic in the equity-research plugin of the `anthropics/financial-services` repository on GitHub.